An agent loop built on the Claude API never has to run its own tools for a paused turn. If the response leaves a call waiting for your code (a client `tool_use` block, whether user-defined or an Anthropic-schema tool such as the Bash tool), the stop reason is `tool_use`, even when an unrun server tool call sits beside it. If the API merely suspended its server-side loop, no client call is outstanding, and that state is the one reported as `pause_turn`.